**Q: Shutting down a Docker Compose MCP tunnel for Claude Enterprise. Is `docker compose down` all there is?**

It's one part. From the install's deployment directory, stop the tunnel client first and then remove the containers:

```bash
docker compose stop tunnel-client && docker compose down
```

Next, take any daily renewal for this install out of the host's schedule.

Finally, run `docker compose ls -a`. If it lists other projects from the same directory, stop each of those too, adding `-p <name>` after both occurrences of `docker compose`:

```bash
docker compose -p <name> stop tunnel-client && docker compose -p <name> down
```

Do all of this for every install of the tunnel before moving on to archiving it.